**A branch switch and a typed request arrive together**

The working branch has moved to release-2, and the user asks for another test run. On a Claude model with preserved thinking, such as `claude-opus-5-5`, editing the old branch name higher up could invalidate thinking, so both items go out as new content:

```json
[
  {"type": "text", "text": "Environment update: the current branch is now release-2."},
  {"type": "text", "text": "Run the tests again."}
]
```

The updated value occupies a separate text block, which follows tool results when there are any. Anything the user types mid tool loop has the same destination: the `content` of the user message.